The `email` claim of a Google identity token is the service account's human-readable address, and an Anthropic federation rule for the Claude API should match it together with `sub`, the account's opaque numeric unique ID. A decoded token used in Workload Identity Federation (WIF) also holds `iss`, `aud`, `azp`, `email_verified` and `exp`:

```json
{
  "iss": "https://accounts.google.com",
  "aud": "https://api.anthropic.com",
  "sub": "104892...",
  "azp": "104892...",
  "email": "inference-worker@my-project.iam.gserviceaccount.com",
  "email_verified": true,
  "exp": 1775527120
}
```